Slack handed a developer more than an access token when she connected her daily standup summarizer. She also has a renewal token, a client ID and a client secret, and she has been keeping them in a loose config file because she did not know where they fit.

In Claude Managed Agents (beta), they belong in the `refresh` hash of an `mcp_oauth` credential. That credential type stores OAuth details for an MCP tool server inside a vault, the platform's credential container. The hash has five keys: `token_endpoint`, `client_id`, `scope`, `refresh_token` and `token_endpoint_auth`. In the Ruby SDK:

```ruby
refresh = {
  token_endpoint: "https://slack.com/api/oauth.v2.access",
  client_id: "1234567890.0987654321",
  scope: "channels:read chat:write",
  refresh_token: "xoxe-1-...",
  token_endpoint_auth: {
    type: "client_secret_post",
    client_secret: "abc123..."
  }
}
```

She passes it as `refresh:` inside the `auth` hash of `client.beta.vaults.credentials.create`. The client secret sits one level deeper, within `token_endpoint_auth`.